**Q: Our provisioning tool only has a field for an API key. I keep hearing that role changes in the Claude Admin API need an access token. Are we just stuck?**

You have a way out. Role changes count as sensitive actions, meaning Admin API requests that can change access, weaken protections, or move data, and API keys are blocked from them by default in a Claude Console organization. An admin can make an exception that lets API keys perform them.

The exception is intended for two situations. One is yours: a tool that can't send an access token. The other is an automated job that has to manage admins. It carries a cost, since anyone who finds a leaked key gains the same ability to perform sensitive actions.